The dropdown in a coding bootcamp's grading tool should show every container setup instructors have made, one per assignment type. It makes a single request, and an instructor reports that hers is missing from the list.

A single call may not cover them all. In Claude Managed Agents these setups are environments, reusable configuration templates for the containers that sessions use, and the list operation is paginated:

```
GET /v1/environments
```

Two parameters control the pagination, `limit` and `page`. The dropdown code should treat each response as one page of results and keep requesting further pages until it has them all. If the tool already stores the ID of the instructor's environment, it can skip the listing for that one and fetch it directly with `GET /v1/environments/{id}`.